**"Fix an npm 12 install"**

"Fix an npm 12 install" is the procedure in the Claude Code docs for people whose shell runs npm version 12. It takes the place of the standard global install, `npm install -g @anthropic-ai/claude-code@latest`. To find out whether it applies, check the npm version in the shell where the install will run:

```bash
npm --version
```

Output that starts with `12` means this procedure is the one to follow.